Generated files, build artifacts and third-party code add noise to Claude Code sessions in a large codebase, and a team can exclude them once for everyone. Anthropic's article "How Claude Code works in large codebases" advises using `.ignore` files and committing `permissions.deny` rules to `.claude/settings.json`, so the exclusions live under version control and no developer has to set them up individually. An engineer whose job is building code generators may need those files, and can override the project-level rules in local settings while teammates keep the shared ones.